Before quoting a fixed price for a virtual museum tour in Unity, a freelance developer wants to know how current Zoom's video tooling for that engine is compared with the phone and desktop versions she has used before.

The partner-built Zoom plugin for Claude (anthropics/knowledge-work-plugins repository) addresses this in its video-sdk skill. Under the heading "Contradictions or drift to watch", its Unity versioning and compatibility reference says that the Zoom Video SDK Unity wrapper release, `0.0.2-beta`, is substantially behind the native 2.5.0 package family. "Native" here refers to the platform SDKs, such as those for Android, iOS and macOS, as opposed to the wrapper for Unity.

For her quote, she should not assume that what she knows from the 2.5.0 packages carries over. The same reference says to validate each API or event in the wrapper's reference docs before implementation.